**Q: I was traveling during Code w/ Claude SF 2026 and missed the livestream entirely. Can I still watch, and is there anything from companies actually shipping agents?**

Yes on both counts. Anthropic's May 12, 2026 recap said the keynote and breakout session recordings from Code w/ Claude SF 2026, its annual developer conference, were on YouTube. The talks cover two kinds of material. Some go behind the scenes of building Claude with Anthropic teams. Others cover how customers such as Asana, Cursor, GitHub, Replit, and Vercel are designing production-ready agents, which Anthropic described as pushing the boundaries of agentic development.